`sandbox.enabled` is the Claude Code setting that switches on Bash sandboxing, the feature that limits where Claude's shell commands can write and which websites and servers they can connect to. Placed in the user settings file `~/.claude/settings.json` with the value `true`, it turns sandboxing on across projects, whereas the `/sandbox` command covers a single project.

```json
{
  "sandbox": {
    "enabled": true
  }
}
```

You don't have to edit the file by hand, since you can ask Claude to add the setting for you. Bash sandboxing isn't a security boundary.